Red rectangles for the places where text should be entered and blue rectangles over label text make the bounding boxes in `fields.json` visible before a non-fillable PDF form is filled. The research-agent PDF skill in anthropics/claude-agent-sdk-demos calls these pictures validation images, and its FORMS.md asks for one per page. They come from the following command, whose four arguments are the page number, the `fields.json` path, the input image and the output image. The working directory is the one holding FORMS.md, and the script is `create_validation_image.py`:

```
python scripts/create_validation_image.py <page_number> <path_to_fields.json> <input_image_path> <output_image_path>
```